**Code review: a checkpoint fetch for the Access Transparency transparency log**

A teammate submitted this shell command for a job that uses a parent-organization Compliance Access Key. It fetches a checkpoint, the signed statement that commits to every entry in the beta transparency log of Access Transparency events.

```bash
curl --fail-with-body -sS \
  "https://api.anthropic.com/v1/compliance/transparency_log/checkpoint" \
  -H "x-api-key: $ANTHROPIC_COMPLIANCE_ACCESS_KEY" \
  -H "anthropic-version: 2026-10-21"
```

**Headers are correct.** Both `x-api-key` and `anthropic-version` are present, as every Compliance API request requires. An empty or unavailable version value would yield `400`, and so would an organization without the Compliance API enabled.

**Blocking: `organization_id` is missing.** Each request reads a single organization's log. The parameter is optional only for an organization-level key, where any value supplied must be the key's own organization. A parent-level key must name one child each time, and omitting it returns `400`. Either the organization UUID or the `org_...` tagged ID works. In the corrected URL, `ORG_UUID` is a shell variable holding the child's UUID:

```bash
"https://api.anthropic.com/v1/compliance/transparency_log/checkpoint?organization_id=$ORG_UUID"
```

A malformed value is rejected with `400`, as is an unknown query parameter or an invalid value for one of the endpoint's own parameters. One more `400` applies to keys covering the whole parent organization: it occurs when the Compliance API is enabled for the organization but not for its parent.

**Blocking: where the expected origin comes from.** The pull request description proposes taking the origin from the first line of the response. Instead, copy the UUID from the Claude Console's Organization page (`platform.claude.com/settings/organization`) and construct `axt.anthropic.com/<organization UUID>` locally. The feed's `organization_uuid` holds the same value, but the identifier that ties a checkpoint to you must not be supplied by the API being checked.